Sorting emails into "spam" or "not spam" is a short-label job, and Claude puts little reasoning into it because there is little to gain. The same holds for a simple lookup. Refactoring a function, working through an equation, analyzing a data set, or running as an agent is different, since each result depends on steps. Work of that second kind, meaning math, coding, analysis, and agent tasks, is where the Claude API's thinking feature helps most.